**"Start fresh" in a Claude Enterprise domain claim**

"Start fresh" is one of the options a user sees when a Claude Enterprise admin claims the company's email domain, a process that closes the personal Claude accounts tied to it. Choosing it means that none of the existing personal data moves to the organization's Enterprise workspace. The personal account closes, and its data is deleted per Anthropic's data retention practices. The choice can't be undone.